**Is `sources` only filled in when I ask for inherited settings?**

*"I assumed the `sources` part of a Claude Tag workspace response only matters with `include_inherited=true`, so my parser skips it otherwise. Fine?"*

That assumption is off. On the Claude API's beta Get Slack Workspace endpoint (`GET /v1/organizations/claude_tag/slack_workspaces/{id}`), `sources` names the settings level each value comes from in both modes, with or without `include_inherited`.

The parameter decides what `settings` contains: the workspace's own stored values by default, or the values that apply once the organization's Slack defaults are considered when it is `true`. With `true`, every member of `sources` names a level. If you want to explain where a value originates, read `sources` whichever way you called the endpoint.